**Finding out what Claude did in a connected tool**

To see which actions Claude took in a connected tool and at what time, a team can look at that tool's own log. The entries are identifiable because Claude works there under an account of its own. This is what makes Claude Tag's actions attributable, including for sensitive tasks that members run in a private channel with tools connected to that channel alone.